A cloud engineer at a credit union is sketching a system to catch suspicious payments as they happen. Two boxes on her whiteboard are still blank: what calls the AI model when a payment looks risky, and where the current risk rating is kept.

The real-time transaction monitoring architecture in Anthropic's financial services guide to building autonomous AI agents fills both. AWS Lambda triggers Claude's analysis on high-risk transactions, and Amazon DynamoDB maintains the real-time fraud scores.

According to the guide, this pairing enables instant decisions that balance security with customer experience. The two services sit within a larger design in which Claude runs in Bedrock, and Bedrock's streaming inference is combined with Amazon Kinesis Data Streams. On her diagram, Lambda goes between high-risk transactions and Claude, and DynamoDB is the store for the scores.